**Q: For the scenario check in the 3-statement-model skill, every metric should be highest in Upside and lowest in Downside, correct?**

That holds for earnings, cash flow and margins, but leverage runs the other way. The scenario hierarchy check in the 3-statement-model skill, part of Anthropic's financial-services repository, expects Upside > Base > Downside for the absolute metrics: net income, EBITDA and free cash flow (FCF). The same order applies to the margins GM%, EBITDA% and NI%, which are the gross, EBITDA and net income margins. For leverage credit metrics the order is inverted to Upside < Base < Downside, so leverage should be lowest in the Upside case and highest in the Downside case.